Emphasizing incremental progress is a state management practice for long-horizon Claude tasks. It consists of two explicit requests in the prompt: that Claude keep track of its progress, and that it focus on incremental work. The practice sits alongside structured formats for state data, freeform text for progress notes, and git for logs and checkpoints.